Wedding planners subscribe to a seating-chart assistant whose Claude calls leave from two AWS accounts, one for staging and one for production, both through Amazon Bedrock. The developer wants every call credited to the right planning agency and is hunting for the place to register agencies.

Claude Platform user profiles do this attribution, and for Amazon Bedrock they are created in an organization on the Claude API. Creating them on Claude Platform on AWS instead is the alternative.

Linking comes first. Each AWS account that sends user profile IDs to Amazon Bedrock must be linked to the organization that creates the profiles, so if staging and production both send IDs, both need a link. Because an account can't be unlinked by the developer afterward, the organization should be settled beforehand. Once linked, requests carry the ID in the body's top-level `user_profile_id` field and still authenticate with AWS credentials.